**All my backend keeps is a session ID in Postgres. Is that enough to hand a Claude Managed Agents agent more work next week, or do I need to wake the session up first?**

The ID is enough. Sessions in Claude Managed Agents (beta, header `managed-agents-2026-04-01`) persist between interactions, and there is no wake-up or resume step. Look up the stored ID and send an ordinary `user.message` event, the same kind that starts a session. With the Python SDK:

```python
client.beta.sessions.events.send(
    stored_session_id,
    events=[
        {
            "type": "user.message",
            "content": [
                {
                    "type": "text",
                    "text": "Now run the tests against the changes you made earlier.",
                },
            ],
        },
    ],
)
```

The agent continues from there. If you want to watch the response live, open the event stream before sending, because a stream delivers only events emitted after it opens. Sandbox files are preserved for only 30 days after the sandbox is created.